`anthropic-sdk-go` 1.61.0, the Anthropic Go SDK release of 2026-07-24, added the model `claude-opus-5`. It also introduced blocks that represent adding a tool and removing a tool, together with events named `tool_change`. The model and the tool-related types were delivered in this one version.